A purchasing manager at a retailer moves between the company's ERP system, supplier websites, spreadsheets, email and the phone to finish a single order, and she wonders if an agent could work across all of them. Duvo builds AI agents for this. According to Anthropic's guide "The Founder's Playbook: Building an AI-Native Startup," Duvo's agents run procurement, supply chain and category management processes across ERPs, supplier portals, spreadsheets, email and even phone calls. The company is built entirely on Claude. It uses the Agent SDK to orchestrate across workflows, and in those workflows every API call runs under Anthropic's Zero Data Retention mode.